`transparency_log_inclusion_proof` is the fixed `type` of the JSON that the Compliance API's inclusion endpoint returns for the Access Transparency transparency log (beta). `leaf_index` echoes the requested position. `hashes` holds the audit path's base64 sibling hashes, leaf first and root last. `checkpoint` is the latest signed checkpoint, which carries the tree size and is what the proof verifies against. A shortened example:

```json
{
  "type": "transparency_log_inclusion_proof",
  "leaf_index": 41,
  "hashes": [
    "mUdyOWMp0zXIq0CDMvSYDUSBl9yAvnTZzdm51RwWpUM=",
    "..."
  ],
  "checkpoint": "axt.anthropic.com/25f6429a-3293-49bf-afed-cb312911554b\n42\n..."
}
```